ORTEX's plugin for Claude is led by short interest, but its data extends further. It also offers options data, stock scores and peers, fundamentals and prices. Two kinds of calendar are included, one for earnings and one for macro. US Congress trades and ETF data complete the list that the plugin's Claude marketplace listing gives in addition to the short-interest measures.